The `k12-lesson-plan-creation` skill, included with Claude for Teachers, describes how Claude hands finished materials to a teacher. Claude says in plain words what it made and where, and gives the links. It tells the teacher they can print after exporting to PDF, and it asks for any changes they want to make. It doesn't talk about tools or formats.